**Finding out that auto-compact is off in Claude Code**

A Claude Code user whose auto-compact is switched off can turn it on again in `/config`. Since version 2.1.235, dated August 18, 2026, Claude Code has surfaced both pieces of information, that auto-compact is disabled and that `/config` is where to restore it, in one message. That message is the context-limit error.